**I keep seeing "AI Fluency" on Claude Academy. Isn't that just a fancy name for picking up some practical tricks with AI tools?**

Practical skill is one part of it, but the term covers more. Claude Academy's course "AI Fluency: Framework & Foundations" describes AI Fluency as developing four things: practical skills, knowledge, insights and values. All four serve the same purpose, which is helping you interact with AI systems in ways that are effective, efficient, ethical and safe. Because values appear on that list next to skills, a set of tricks alone does not match the course's definition. The lesson "Why do we need AI Fluency?" discusses this in its video.